**Our customers apply for EFS themselves. What's left for me to fix?**

*My monitoring shows a 404 on the newest eligibility list, a 403 when marking, and one customer with an empty status. Customers go to Anthropic directly in our arrangement.*

Neither error needs a fix. When customers apply to Anthropic directly for Enterprise Frontier Safeguards (EFS), your platform doesn't get the eligibility list and doesn't mark customers, so that 404 and that 403 are both expected.

The empty status fits too. Such a customer has no mark, and `programs.efs` can stay empty until Anthropic approves them. Retrieve the individual user profile once more without any beta whose name starts with `user-profiles-`, because some of those omit `programs`. If it's still empty, ask the customer how far along their application is.